Five workstreams make up the warehouse software rollout that Victor supervises, and the training team has been silent for weeks. He worries that a status report will simply skip training, leaving readers to assume all is well.

When Claude in Claude.ai builds a status report from connected tools, it sometimes can't find certain information, perhaps because there is no Slack discussion or the Google Drive files haven't been updated. In that case it is better for the report to say "no progress documented" than to have the gap silently smoothed over. Victor can specify this handling in his prompt:

```
If you don't find information for a work stream, note that explicitly rather than omitting it.
```

The instruction asks Claude to keep the training workstream in the report with an explicit note about the missing updates, which shows Victor whom to follow up with.